**How do I start a Claude Cowork session? My coworker says to click "Cowork," but I don't see that option anywhere.**

The usual steps are:

1. Open Claude at claude.ai, in the Claude Desktop app, or in the Claude mobile app.
2. Select "Cowork" in the message box.
3. Describe the task you want done.
4. Review Claude's approach, then let it run.

If your message box shows no "Chat" and "Cowork" options, you have the new Claude experience, which combines chat and Cowork. In that case skip step 2, because every conversation can take on a Cowork task. Just describe the work you want Claude to complete. Cowork requires a paid plan.